Tomás administers Linux machines for a small game studio. He has built a disposable VM from his runner image, with the same outbound restrictions as his real Claude Code runners. He now wants a baseline showing that his test addresses work when nothing blocks them, and he wonders whether he must remove the restrictions first.

He doesn't need to. In setup for Claude Code's self-hosted Agent Proxy (public beta), the runner egress rule, which limits what runners can reach, lets root through. So the control run of the egress check script, `egress-check.sh`, is simply a run as root on the throwaway VM.

In that run, lines that end in `connects` or `answers` print `FAIL`, which is expected outside the rule. Afterward, Tomás runs the script again under the rule, with the runner unit's settings.